`enabled`, at `tools.agent_toolset_20260401.configs.web_search.enabled`, is an optional Boolean in the `anthropic_beta_agent` resource of the Anthropic Terraform provider, which defines a Managed Agents agent. It sets whether the web search tool is enabled and available to Claude. The value given here overrides the setting in the toolset's `default_config` block, `tools.agent_toolset_20260401.default_config`.

```terraform
# inside tools.agent_toolset_20260401.configs.web_search
enabled = false
```